Calling Opus only at the difficult points of a task, and leaving every other response to a faster and cheaper model, is the pattern Sendbird engineer Clara Park described in Anthropic's Delight.ai case study. In her account, the less expensive model stays in charge of the job throughout. At a step it cannot work out alone, it stops, asks Opus for help, takes back either a plan or a correction, and resumes. The Claude feature she was describing is the advisor tool.